**`thread: false` in the Anthropic Ruby SDK tool runner**

`thread: false` is an option of the beta tool runner in the Anthropic Ruby SDK, `client.beta.messages.tool_runner`, which executes tools and continues the conversation automatically. With this option, the runner sends the whole history with every request. Without it, the runner keeps the conversation in a message thread, which is the default. The option is also the condition for changing `system_` or `tools` during a run, because both stay fixed otherwise. In this example, `Calculator` is an `Anthropic::BaseTool` subclass:

```ruby
runner = client.beta.messages.tool_runner(
  model: "claude-sonnet-5-6",
  max_tokens: 1024,
  thread: false,
  messages: [{role: "user", content: "What's 15 * 7?"}],
  tools: [Calculator.new]
)
```